**Knowing when a webhook endpoint listing is complete**

A script that audits organization webhook endpoints (Claude API, beta) must tell a partial page from the full set. The signal is `has_more` in the response of `GET /v1/organizations/webhooks`. While it's `true`, repeat the request with `after_id` set to the `last_id` you just received. The default page size is up to 20, and `limit` raises it as high as 100. An organization without endpoints gets an empty list, in which `"data": []` appears with `"has_more": false`.